Condensing a stored chat history from Python takes five arguments: a model such as `claude-opus-5-6`, a token cap of 16000, the beta name, the messages, and an instruction to summarize. The messages may be typed `list[BetaMessageParam]`, imported from `anthropic.types.beta`. All five go to `client.beta.messages.create` in Anthropic's Python SDK, which then performs on-demand compaction, a Claude API beta.

```python
import anthropic
from anthropic.types.beta import BetaMessageParam

client = anthropic.Anthropic()

def summarize(history: list[BetaMessageParam]):
    return client.beta.messages.create(
        model="claude-opus-5-6",
        max_tokens=16000,
        betas=["compact-2026-09-04"],
        messages=history,
        compaction={"type": "summarize"},
    )
```